# Code review: a shortened cosign check for MCP tunnel releases

A teammate proposed trimming the release check for a Claude Enterprise MCP tunnel to a single `cosign verify` on the gateway image, with a digest looked up in the registry. The reviewer asked for four changes.

**Cover all three artifacts.** The chart and the client image need checking alongside the gateway image.

**Check provenance too.** Each reference gets `cosign verify` followed by `cosign verify-attestation --type slsaprovenance1`.

**Take digests from the MCP tunnel releases page.** Older signed releases pass the signature check, so a registry lookup can yield a valid but unintended release. The chart version and the three `sha256:` digests from the releases page replace the placeholders here and in later upgrade commands.

**Use the right cosign version and identity.** The check needs cosign 3 or later. If the signing identity changes, the releases page gives the new `--certificate-identity-regexp` value.

The approved version:

```bash
(
  set -- \
    --certificate-identity-regexp '^https://github\.com/anthropics/(mcp-gateway|tunnel)/\.github/workflows/publish\.yml@refs/heads/main$' \
    --certificate-oidc-issuer https://token.actions.githubusercontent.com
  for REF in \
    us-docker.pkg.dev/anthropic-public-registry/charts/tunnel@<chart-digest> \
    us-docker.pkg.dev/anthropic-public-registry/images/tunnel-gateway@<gateway-digest> \
    us-docker.pkg.dev/anthropic-public-registry/images/tunnel-client@<client-digest>
  do
    cosign verify "$@" "$REF" > /dev/null &&
      cosign verify-attestation --type slsaprovenance1 "$@" "$REF" > /dev/null &&
      echo "Verified $REF" || exit 1
  done
)
```

The `&&` chain prints `Verified $REF` only after both checks succeed, and the first failure stops the loop. Three `Verified` lines clear the release for deployment by those digests. With fewer, it must not be deployed.